Shorter prompts did little for a freight-quoting agent, and neither did shorter answers. Its developer adds up the time spent in Claude's responses and finds that it covers only part of each quote's duration.

The remainder has a place in the approximate task-time equation for a Claude API application:

```
task time = calls × time to first token + output tokens ÷ output speed + everything else
```

"Everything else" is what happens outside the model. It covers tool execution, the network, queues, a compaction, a rate-limit retry, and the application's own processing.

For the freight agent, that list works as a checklist: how long the carrier-rate tools run, whether jobs sit in a queue, whether a compaction or rate-limit retry happened mid-task, and how long her own code takes between calls. Less time outside the model is one of the five ways to shorten a task.